Hannah, a data engineer, is designing a database table for records of agent work on Amazon Bedrock. Before choosing columns, she wants to see what one record looks like.

List Session Threads, in Claude's beta Managed Agents API on Amazon Bedrock, returns thread objects in its `data` array. In the endpoint's example response, a thread has `"type": "session_thread"`, an `id` prefixed `sthr_` and a `session_id` prefixed `sesn_`. Its simple fields look like this:

```json
{
  "id": "sthr_011CZkZVWa6oJjw1rgXZpnBt",
  "archived_at": null,
  "created_at": "2026-03-15T10:00:00Z",
  "parent_thread_id": null,
  "session_id": "sesn_011CZkZAtmR3yMPDzynEDxu7",
  "status": "idle",
  "type": "session_thread",
  "updated_at": "2026-03-15T10:00:00Z"
}
```

The example thread also carries three nested objects, trimmed above: `agent`, `stats` and `usage`. Since `parent_thread_id` and `archived_at` are both null in the example, Hannah makes those two columns nullable.